Full Disk Access is the macOS permission that the Claude Code iMessage plugin needs in order to read `chat.db`, the Messages database, which macOS TCC protects. The permission belongs to whichever app launched bun: Terminal.app, iTerm, Ghostty or an IDE. On the server's first read, macOS shows a prompt naming that app, and the user clicks **Allow**. After a click on Don't Allow, or when no prompt appears, the user adds the terminal by hand in **System Settings → Privacy & Security → Full Disk Access**. Lacking the permission, the server exits immediately with `authorization denied`.